Serval's help desk agent resolves employee requests in Slack or Microsoft Teams, according to the Claude Marketplace listing for Serval, an AI-native service management platform powered by Claude. The agent works under a stated limit: it uses only workflows that admins have approved and published. A workflow that has not been through that approval and publication is not one the help desk agent uses.